A full month fits in one Claude Platform report grouped by project, by project tags (5 at most), or by both, and adding `cost_type` or `token_type` keeps the 31-day maximum. Grouping by anything else as well, `model` for example, shrinks the maximum to 3 days while the allowance of 5 project tags stays. In the Usage and Cost Analytics API (beta, `analytics-usage-cost-2026-08-24`), both ranges hold only when `time_bucket_width` is `1d` or not set.